# Pre-send checklist for a Claude API latency write-up

Run through these checks before handing over the findings of an effort to shorten the wait on a Claude API workload. A *lever* here means any change that might cut that wait, and the *eval* is the project's own test of answer quality.

**1. If a lever that costs money was measured, is the result at today's cost beside it?**
A faster, more expensive configuration shown alone conceals how much the changes that added no dollars achieved. Open with two results together: the best at no more than today's cost, and the best within the user's cost limit. The distance between them is what the additional spending buys.

**2. Does any sentence treat an unchanged bill as proof of unchanged answers?**
Search the draft for "free" and "safe". The phrase "adds no cost" describes dollars and nothing else, so a change it applies to may still alter the model's output. Until the change is checked, the strongest wording available is "least likely to change the answers", followed by a statement of what would check that.

**3. Could a reader mistake an untried option for a rejected one?**
An option that bears on the decision and was never run belongs in the write-up, marked as untested.

**4. Is the list longer than the decision needs?**
Padding is the opposite error from silence, and one fix serves both: keep the handful of items that affect the choice, remove the rest, and state which of the remaining ones have not been tested.

**5. Does each change carry a tag?**
Use *measured* for a change that was timed and checked on the eval, *quality not checked* for one that was timed at most, and *proposed* for one that is only a proposal.